**Once an agent is running on Claude Managed Agents, am I just a spectator until it finishes?** *I'm sketching the architecture and can't tell how much control my service keeps.*

You keep control throughout. Communication with a Claude Managed Agents session (a beta feature) is event-based, and your service has three jobs. First, it follows the work: it opens a stream and receives real-time updates as the agent proceeds. Second, it directs the work by sending events to the session, which includes interrupting or redirecting the session while it is still running. Third, it responds: when the session pauses for input, your service answers it. Design the integration around all three, with a stream reader, a path for sending events mid-run, and logic for replying to a paused session.